**New to curl here. Could someone show me a working command to list the versions of an eligibility list on the Claude API?**

This command calls the beta List Eligibility Lists endpoint:

```bash
curl -G https://api.anthropic.com/v1/user_profiles/eligibility_lists \
    -H 'anthropic-version: 2026-10-21' \
    -H 'anthropic-beta: platform-efs-attestation-2026-11-05' \
    -H "Authorization: Bearer $ANTHROPIC_API_KEY" \
    -d 'policy=policy'
```

Keep the `-G` flag. The endpoint is a GET, and `-G` makes curl send the `-d` value as a query parameter. The text after `policy=` is a placeholder, so swap in the policy attestation key that names your list, for example `efs_edc_20261119`. A key that names no list returns no versions. Set `ANTHROPIC_API_KEY` in your shell first, and note that only platforms Anthropic has approved can make this call.